**We want per-message effort on Claude Mythos 5.2 and can deploy to Vertex AI, Foundry or Claude Platform on AWS. Which has the fewest obstacles?**

Google Cloud Vertex AI. There, as on the first-party Claude API, per-message `effort` (set in a system message's `output_config`) is open to any organization that sends the beta header `mid-conversation-output-config-2026-07-01`.

Claude Platform on AWS won't do for your case, because it excludes the Mythos models from this feature. Microsoft Foundry works with a condition: the Mythos models, the Fable models and Claude Opus 5.6 get per-message `effort` only on Hosted on Anthropic deployments, so a Hosted on Azure deployment doesn't qualify for them. The feature is in beta on every one of these platforms.